The review-contract skill of Anthropic's Legal Productivity Plugin looks for the organization's contract review playbook in local settings, for example `legal.local.md` or a similar configuration file. According to the skill, the playbook should define three things. Standard positions are the organization's preferred terms for each major clause type. Acceptable ranges are terms that can be agreed to without escalation. Escalation triggers are terms that require senior counsel review or outside counsel involvement.